**Refused every time, however often the command reruns**

Naledi's automation calls `claude -p` with transcript writes suppressed. One resume now fails with `Error: cannot resume into worktree <path>`, and the error adds that the same command will be refused again.

Her session is bound to a git worktree, a separate working directory, and Claude Code has refused that binding as unsafe. Normally it clears the binding before exiting and records the clear in the session transcript, so the following resume runs in the current directory. With transcript writes suppressed, the clear can't be saved, and rerunning the identical command meets the same refusal.

The error names two ways to continue without the worktree:

* Pass `--fork-session` when resuming.
* Start a new conversation.

Naledi picks one and removes the blind retry from her script. The same behavior applies to resumes through the Agent SDK when transcript writes are suppressed.